The `model_id_overrides` lines, commented out in each cloud provider's sample settings for self-hosted Claude Managed Agents, fix a mismatch between the ID that the server sends and the ID under which your cloud account has the model. Uncomment them and map the Claude API ID to the account's ID. The two must name the same model, because each request is built for the model that the agent names.

```yaml
inference:
  provider: vertex
  region: us-east5
  project_id: my-project
  model_id_overrides:
    claude-haiku-4-5: claude-haiku-4-5@20251001
```